To record that a Claude project belongs to code `CC-1042`, an organization pairs that code with a category such as `cost_code`. In Claude's project tags, a beta feature on Enterprise plans, the code is called the value and the category is called the tag. A project that also needs a client reference gets a second tag such as `client_matter`. Sixteen tags is the maximum per project, and no tag can hold two values on the same project.